**List all events of a Managed Agents session in Go, no stream. Do I handle pages myself?**

You don't. The Go SDK offers `client.Beta.Sessions.Events.ListAutoPaging`, which returns an auto-paginating iterator over the events of a Claude Managed Agents session, so one loop moves across pages for you:

```go
iter := client.Beta.Sessions.Events.ListAutoPaging(ctx, session.ID, anthropic.BetaSessionEventListParams{})
for iter.Next() {
    event := iter.Current()
    fmt.Printf("%s: %s\n", event.Type, event.ID)
}
if err := iter.Err(); err != nil {
    panic(err)
}
```

`iter.Next()` drives the loop, and `iter.Current()` returns the event at the current position, with fields such as `Type` and `ID`. The call that creates the iterator returns no error value, so check `iter.Err()` once the loop has ended.